# Troubleshooting: a Plugins API marketplace validation request fails

The Plugins API, available only to Claude Enterprise organizations, can check plugin marketplace content before you connect it. Both validation endpoints take an Enterprise Admin API key with `read:plugins` or `write:plugins`. Content problems arrive inside a successful response, so a `400` or `413` points to the request itself.

**`400` from `POST /v1/organizations/plugin_marketplaces/validate_repository`.** Look at `repository_url` first. It must be present, be at most 2,048 characters, hold no credentials, and match `https://github.com/{owner}/{repo}`. A `.git` suffix is fine. Another host, a longer path such as `/tree/main`, or a port other than 443 or 80 is refused. The body must be a JSON object with no fields beyond `repository_url` and `ref`.

Next, check `ref`. It is rejected when it is empty, exceeds 255 characters, contains `..`, or uses anything other than ASCII letters, digits, `.`, `_`, `-`, `+` and `/`.

**Success, but `valid: false` and a missing branch.** A well-formed `ref` for a branch that the repository lacks is not an HTTP error. The report's `manifest_error` says the branch was not found.

**`400` from `POST /v1/organizations/plugin_marketplaces/validate_archive`.** Send `multipart/form-data` with exactly one `archive` part, as a file part with a file name, and no other form field.

**`413` from `validate_archive`.** The `archive` part or the declared body length is over 32 MB. Trim the archive, or validate the repository by URL.

**A report that may change on retry.** Resending the same request later might succeed when the report carries one of these codes: `marketplace_host_rate_limited`, `marketplace_host_server_error`, `marketplace_host_timeout`, `marketplace_host_unreachable`, `marketplace_repo_access_denied`, `marketplace_sync_transient_fetch_budget_exhausted` or `marketplace_validate_network_error`. The code `marketplace_validate_deadline_exceeded` is usually transient too.